To see how a legal topic such as data breach notice rules differs across states or countries, a legal team can get a one-table comparison with links to the underlying law from the Jurisdiction survey matrix artifact in Anthropic's Claude for Legal gallery. Catching mismatched quotes, incorrect page numbers, and sources that fail to support a claim is a different job, done by comparing a legal document against its sources. In that gallery of interactive tools, the artifact for this job is Cite check.